Reading long regulatory guidance documents is slow, and a consultant advising a biotech client would rather type a question in ordinary language and get an answer she can trace to its origin. The Cortellis CMC Intelligence MCP, Clarivate's connector in the Claude marketplace, is built for that kind of use. According to its listing, users ask natural language questions and receive accurate, referenced answers supported by authoritative regulatory sources. The listing also says users can navigate complex guidance directly within Claude. One condition applies: the content reachable through the connector is the content the user has subscribed to and licensed. The consultant would therefore be working, inside Claude, with the Cortellis CMC Intelligence material covered by her subscription and license.